**List of effort levels for Claude Opus 4.8? I only remember low, medium and high.**

There are five, so your list is missing the top two. The effort parameter on Claude Opus 4.8 accepts `low`, `medium`, `high`, `xhigh` (extra high) and `max`. It tunes Claude's intelligence against token spend: moving down the scale gives up capability for faster speed and lower cost.

In brief, `low` suits short, scoped or latency-sensitive work that is not intelligence-sensitive, and `medium` suits cost-sensitive work. `high` is the minimum for most intelligence-sensitive uses, and `xhigh` is best for most coding and agentic uses. `max` is worth testing on intelligence-demanding tasks, though it can show diminishing returns and sometimes overthinks.